**Q: We keep our books in 1C and ship with QuickShipper. What can Claude do with those through Waybill.ge?**

Claude can answer read-only questions about both. The Waybill.ge plugin, which connects Claude to a company's financial systems in Georgia, supports read-only questions about accounting kept in Balance.ge or in 1C (OneSoft), about deliveries in QuickShipper, and about vehicles in GeoNav. Read-only means that Claude looks at the data in order to answer you and does not change it. In your setup, you could ask in plain language about your 1C (OneSoft) accounting or about your QuickShipper deliveries. A company that uses Balance.ge for its accounting gets the same kind of question-only access, and GeoNav vehicles are covered on those terms too.